**Our logs record only the status and error type of failed Claude Messages API calls. What else should we capture to explain a 429?**

Add the `error.details.error_code` field and the error message. Status and type aren't enough, because two different limits produce a 429 with the error type `rate_limit_error`: a rate limit, which caps usage over a period of time, and a ramp limit, which caps how fast your organization's token usage on a model grows. On the Messages API, a ramp limit response has `error.details.error_code` set to `ramp_limit_exceeded`, and that value tells the two apart. The message is worth storing too, since for a ramp limit it usually states your current ramp limit, the step, and your rate limit.